`dialogExpiry` sets the deadline, five minutes by default, at which Claude Code's mid-session Fable usage-credits prompt can close. That prompt asks whether to continue on a Fable model using usage credits, and normally it waits until you answer. It can close at the deadline instead in four kinds of session: a session with Remote Control connected, a split-pane teammate session, a background session, and a session in an Agent SDK application such as VS Code.